A batch request that asks Claude Opus 5.6 for more than 128,000 output tokens comes back with an error, whether or not the `output-300k-2026-03-24` beta header is attached. The fix is to request 128,000 tokens or fewer. The setting to lower is `max_tokens`, which the Java and PHP SDKs spell `maxTokens` and the C# and Go SDKs spell `MaxTokens`.